**One customer, two accounts, one sign-in issuer**

A logistics company holds two separate accounts in Tomasz's inventory product, and both trust the same issuer. When Claude signs an employee in automatically, his server can't tell from the issuer which account is meant.

Enterprise Managed Auth, the Claude Team and Enterprise feature that connects users to an MCP server without OAuth consent, has a claim for this. The identity assertion (the signed JWT Claude presents) can carry `aud_tenant`, which is Tomasz's own ID for the customer's workspace, meaning its tenant in his product. It serves when `iss` alone doesn't identify one workspace.

For Claude-issued assertions, the customer's administrator enters the ID in Claude. Otherwise the administrator enters it in the identity provider, if that has the field. Claude doesn't check the value, so Tomasz uses it only to choose the workspace and still validates `iss` against that workspace's trusted issuers.